**Checking a file's type and size before a download**

The format and byte count of a file's preferred downloadable variant can be read from the Claude Compliance API before any bytes are fetched, through Get file metadata at `GET /v1/compliance/apps/chats/files/{claude_file_id}`. A MIME type like `application/pdf` is found in `mime_type`; code-interpreter outputs and other files with no downloadable content may show null there. A byte count like `1048576` is found in `size_bytes`, which is null if the size is unknown.